**Worked Example: One Traveler's Booking With AUTONOMAD**

Suppose a traveler wants a long weekend away with a flight, a hotel and a tour, and has added the AUTONOMAD travel plugin to Claude from the Claude marketplace. The steps below follow what AUTONOMAD's listing says will happen.

1. **Describing the trip.** The traveler tells Claude what trip they want.
2. **Seeing options.** AUTONOMAD finds real flights, hotels and tours.
3. **Choosing.** The traveler picks from what was found.
4. **Paying once.** Claude hands over one link. It books the chosen items together in a single payment, which replaces separate bookings for the flight, the hotel and the tour.
5. **Getting confirmation.** AUTONOMAD says the booking is confirmed in seconds and is saved to Apple Wallet.

Beyond its search tools, the plugin gives Claude seven further tools, meaning named functions that Claude can use. The listing names them as `create_booking_intent`, `get_capabilities`, `get_updates`, `message_autonomad`, `preview_booking_change`, `cancel_booking` and `request_booking_change`.

Now change one detail. Three friends decide to come along, and they want a say in the plans and to cover their own costs. AUTONOMAD offers group trips for this situation, in which everyone votes and each person pays only their own share. Group trips cannot be arranged through Claude, though. According to the listing, they exist only on the AUTONOMAD website and its iOS and Android apps, so the friends would need to plan there.